**New to Rust and to Claude. When a request fails I get an error that prints a sentence. How is my program supposed to tell one kind of failure from another?**

Use the error's types, and treat the sentence as something to print. The Claude API Rust SDK gives you two things to match on. `CallError` is an enum whose variant says what went wrong with the call, such as `CallError::Api` or `CallError::Timeout`. Inside `CallError::Api`, the error's `kind()` method returns an `ApiErrorKind`, such as `RateLimit`. One line imports both:

```rust
use anthropic::{ApiErrorKind, CallError};

if let Err(CallError::Api(error)) = client.messages().create(params).await {
    if error.kind() == ApiErrorKind::RateLimit {
        eprintln!("Rate limited: {error}");
    }
}
```

Logging `{error}` is fine, but never branch on the message text.